**Q: I'm seeing three token numbers in Claude Code that don't agree: the one by the spinner, the output figure in `/usage`, and the one verbose mode shows. Which is right?**

They disagree because each one measures something different.

- The count beside the spinner is a live, approximate tally of the output the current turn has produced.
- The `Usage by model` output figures in the Session block of `/usage` add up the whole session rather than one turn.
- The token count that verbose mode adds measures the size of your context, not a turn's output.

Look at the spinner to see how much the turn in progress has generated, at `/usage` for output across the session, and at verbose mode's count for how large your context is.